MindMeister, the mind mapping product that has a plugin in the Claude marketplace, calls itself "the refreshingly simple mind map tool to explore ideas and visualize information." By its own account, users can map their ideas, store them and share them. MindMeister also claims that millions of people have trusted it since 2007; that figure and date are the company's own statement in its Claude marketplace listing.